Stopping an agent and ending its scripts are separate outcomes when async tools are in use in Claude Managed Agents, which is in beta. Many errors produce only the first outcome: the agent halts and its scripts remain open. For as long as they do, it is normal for the session to keep the status `running`, even though its stream has already delivered a `session.error` event. An interrupt is what ends the open scripts.